# Troubleshooting List Session Resources on Google Cloud (Anthropic managed)

List Session Resources is the beta Claude API call that returns the resources of a Managed Agents session. When a script on Google Cloud (Anthropic managed) misbehaves, compare it with this reference request first:

```bash
curl https://claude.googleapis.com/v1/projects/$ANTHROPIC_GOOGLE_CLOUD_PROJECT/locations/global/workspaces/$ANTHROPIC_GOOGLE_CLOUD_WORKSPACE_ID/invoke/v1/sessions/$SESSION_ID/resources \
    -H 'anthropic-version: 2026-10-21' \
    -H 'anthropic-beta: managed-agents-2026-04-01' \
    -H "Authorization: Bearer $(gcloud auth application-default print-access-token)"
```

**The URL doesn't match the reference.** Check each segment after `claude.googleapis.com/v1`. The order is `projects/` with your project, `locations/global`, `workspaces/` with your workspace ID, then `invoke`, and finally `/v1/sessions/$SESSION_ID/resources`. Project and workspace are part of the path in this form.

**The script sends a different credential.** In the reference request, the bearer token is the output of `gcloud auth application-default print-access-token`. It goes out together with the version `2026-10-21` and the beta value `managed-agents-2026-04-01`.

**Some resources are missing from the result.** Look for a `limit` query parameter, which sets the maximum number of resources per page. If the response's `next_page` field holds a string, request the next batch by passing that string as the `page` query parameter. Alternatively, drop `limit`, since the endpoint returns all resources when it is omitted.

**The script asks for 5000 resources per page.** That value is outside the allowed range. `limit` is an int32 number whose maximum is 1000.

**The script sends `page=2`.** The `page` parameter takes an opaque cursor copied from a previous response's `next_page`, not a page number that you calculate.

**The paging loop never ends.** It should exit when `next_page` is null, which signals that there are no more results.